When I run the TRES Finance ERP rule skill in Claude Code, will it hand me a list of rules as soon as it has my data?

No. The tres-erp-rule-suggestions skill, part of the TRES Finance plugin for Claude Code, has a step called "Discuss with User (Architecture First)", which is Step 4, and its instruction there is "Do NOT propose rules yet." Claude first agrees with you on architecture decisions in a fixed order: inventory strategy, then income/expense strategy, then gain/loss and fees, then ignore rules, and finally missing coverage. The proposed ERP rules, which map your transactions to accounting entries, come in Step 5, once those five topics are settled.